**How do I know when Claude wants a tool run?**

*Do I have to parse Claude's text reply for something like "I'll call the weather function"?*

You don't need to read the prose. When Claude wants to call a tool you've defined, the Claude API response comes back with `stop_reason: "tool_use"`. That value is the signal for your code to execute the function. The response also contains a `tool_use` content block, which names the tool and carries the input Claude wants to call it with. In the Claude TypeScript SDK, with `response` returned by `client.messages.create`, you pick those blocks out like this:

```typescript
const calls = response.content.filter((block) => block.type === "tool_use");
```

Each block's `name` tells you which function to run, and its `input` holds the arguments. Afterward, send the output back to Claude as a tool result.